Kenji runs a small bakery and uses Claude on his Android phone to rework recipes for larger batches. He wants to move to a paid plan and has already reached Settings by opening the side menu and tapping the gear at the bottom. Now he is unsure what to press, since he was expecting a button labeled with the word subscribe.

In Claude for Android, the thing to look for in Settings is a card titled "Want more Claude?" To sign up for the Claude Pro plan, Kenji taps "Upgrade" on that card and then taps "Pro." After that he picks monthly or annual billing, taps "Get Pro plan" and follows the payment instructions to complete the in-app purchase.

There is one exception. If Settings shows him a "Claude Pro" card instead, he taps that card's button starting with "Get Pro plan" and continues with the payment instructions.